The Spotify plugin in the Claude marketplace on claude.com lists six tools. In the order given, they are `create_playlist`, `get_currently_playing`, `search`, `add_to_library`, `fetch_tracks` and `Remove_from_library`. Five of the names are written entirely in lowercase, while `Remove_from_library` begins with a capital R. The plugin itself serves music, podcast and audiobook discovery within Claude.